**Context hydration in complex agentic systems**

Context hydration is the periodic refreshing or injection of context. In a complex agentic system on Claude Platform, two routes avoid prefill, the partial last-turn assistant message that Claude 4.6 and later models and Claude Mythos Preview reject with a 400 error. The system can hydrate during context compaction. It can also hydrate through tools that contain the context, exposing them or encouraging their use according to heuristics such as the number of turns.